`make keys` and `make check` handle signing and proof in the `openshell-policy/` demo of anthropics/claude-quickstarts:

```
make keys && make check
```

The first copies the demo's ceiling, the signed limit that policies must be proved to fit inside, under `state/demo/` and signs it with a local key. The second proves the `hello` profile inside that ceiling and needs `openshell-prover`, which comes with OpenShell, on PATH. Changing `policy/` or `agentpolicy.yaml` later leaves the copy stale, and a change to `policy/` can make the ceiling read as `not signed` or changed. Rerunning `make keys` fixes both; in production the policy owner re-signs.